Users of a manuscript-writing app complain to its product manager, Aaliyah, that connected servers learn their folder locations without asking, and that deleted folders stay in the list. The app is a Model Context Protocol (MCP) client.

The folder list is MCP Roots, by which a client tells servers which directories and files are relevant. Clients that support roots SHOULD do four things. They prompt users for consent before exposing roots to servers. They provide a clear user interface for managing roots. They validate that a root is accessible before exposing it. They monitor for root changes. The consent prompt answers the first complaint, while accessibility checks and change monitoring answer the second. Aaliyah's roadmap should also reflect that Roots is deprecated as of protocol version `2026-07-28`: existing implementations SHOULD migrate to tool parameters, resource URIs, or server configuration.